**Confirming that a Compliance API delete succeeded**

Before recording a Claude Enterprise chat, file, project document, or project as deleted, a client should inspect the Compliance API's response body. Success produces a short confirmation object with an `id` and a `type` discriminator, and `type` is the field to verify. After a chat is deleted, the body looks like this:

```json
{"id": "claude_chat_01H5CWunD7RpVJ5bHa8RCkja", "type": "claude_chat_deleted"}
```

For the chat endpoint, the value to expect is `claude_chat_deleted`.